Building and managing Whenever workflow automations from Claude is the job of a plugin in the Claude marketplace on claude.com. The listing describes that purpose in one line: "Build and manage Whenever workflow automations from Claude." The plugin that does this is called Whenever, the same name as the automations it handles.